# Worked example: one test run with Claude async tools

A Python agent on the Claude Messages API uses `claude-opus-5-6`, a slow `run_tests` tool and the `wait` tool, which Claude calls to pause for results. The application caps one wait at 600 seconds and idling after an ended turn at 1800 seconds. It has already answered a `run_tests` call with `"status": "running"` and keeps the future in the dict `running`. Suppose the next response from `claude-opus-5-6` takes one of four forms.

**Only `wait`, with `timeout_seconds` of 120.** The loop holds the call for the smaller of 600 and 120 seconds:

```python
futures.wait(running.values(), timeout=120, return_when=futures.FIRST_COMPLETED)
```

If the tests finish in time, the next `user` message lists the `wait` answer first and the late result second. Here `wait_id` and `tests_id` are the ids of the two calls:

```python
[
    {"type": "tool_result", "tool_use_id": wait_id, "content": "A result arrived."},
    {"type": "tool_result", "tool_use_id": tests_id,
     "content": "Output of the tests of api:\n227 passed, 1 failed (test_login)"},
]
```

The late result reuses the original id and has no `status`. Had the run raised an error, it would carry the error text and `"status": "failed"`. Had nothing finished, the `wait` answer would read "No news. The wait ended after 120 seconds."

**`wait` plus a quick tool.** No hold happens. The limit is 0, so the loop picks up only calls that are already done and answers both new calls.

**Text and no tool call.** The loop stores the response and waits up to 1800 seconds, a limit chosen to outlast the slowest tool. A finished result goes in a new `user` message. With no result, the loop stops.

**An empty ended turn.** Nothing is stored, so the last message is still the one with the running result. The final result goes into that message and replaces the running one by `tool_use_id`. A progress update would need different treatment.